# Questions and answers: launch options versus Claude Code settings files

These answers assume a user whose `~/.claude/settings.json` contains the following:

```json
{
  "permissions": {
    "allow": ["Bash(npm run *)"],
    "ask": ["Bash(git push *)"],
    "deny": ["Read(./.env)"],
    "defaultMode": "acceptEdits"
  },
  "useAutoModeDuringPlan": false
}
```

**What does the `permissions` part do?**
Sessions open in `acceptEdits` mode. Commands that start with `npm run` go ahead unasked, `git push` waits for confirmation, and reads of `.env` are blocked.

**Can `--allowedTools` open `.env` for a single session?**
No. The flag supplies extra allow rules for that session only, and a deny rule from any settings file keeps blocking what it names. `Read(./.env)` stays in force.

**What does the last key change?**
`useAutoModeDuringPlan` decides whether the auto mode classifier reviews shell commands in plan mode. Left unset or at its default of `true`, the classifier can do that review when auto mode is available. With `false`, every command outside the built-in read-only set raises a permission prompt. The `/config` screen lists it as **Use auto mode during plan**.

**Does this user's `false` always hold?**
It has two exceptions, which apply to user and local files alike. If the file is excluded with an option such as `--setting-sources`, Claude Code v2.1.314 or later ignores it. Cloud sessions can also disregard it.

**Where else can the value be set?**
Its scope covers user, local and managed settings. A `false` placed in managed settings or passed through `--settings` switches the classifier review off.